A recruiting platform's engineer pulls the organization's Claude usage and cost reports, hoping to read off the price of screening one candidate. He finds dollar amounts but nothing that says how many candidates were screened.

That gap is expected. In the `/claude-api cost-optimize` workflow, the baseline is cost per completed task, and the reports provide only the dollars. The denominator, the number of tasks, has to come from the project's owner or from the application's own logs.

The engineer therefore takes the spend from the reports and the count of finished screenings from his application logs, then divides one by the other. Getting the baseline from history this way is free. The figure is worked out per traffic class, meaning per distinct workload, so a live interview-scheduling chat and a nightly résumé job each need their own spend and task count.